A build engineer launches Claude Code from a wrapper script that assembles its list of permitted tools from several variables. A quoting slip chops one rule in half, leaving a fragment with an opening parenthesis and no closing one. She would like to learn about mistakes like this at launch, not midway through a job.

Claude Code 2.1.326 (November 16, 2026) added a startup warning for this. It appears when the value of `--allowedTools`, `--disallowedTools` or `--tools` has an entry that doesn't look like a complete rule.

All three command-line flags are covered, so a broken entry in a list of disallowed tools draws the warning just as one in a list of allowed tools does. When it shows up, she checks the quoting in her script, repairs the incomplete entry and starts Claude Code again.